Capacity planning becomes its own migration task for some organizations leaving Claude Opus 4.8 for Claude Fable 5.2. The affected organizations are those with a commitment to a feature that works with the older model and has no support on the newer one, so capacity for `claude-fable-5-2` traffic on the Messages API must be planned separately. That feature is Priority Tier, which Claude Opus 4.8 supports and Claude Fable 5.2 lacks.